# How to add a Claude Code plugin marketplace from a local path

A marketplace is a catalog that Claude Code installs plugins from. You can add one from a git repository, a URL or a local path. These steps cover a local path.

**1. Point at something Claude Code accepts.** A local source is either a directory containing `.claude-plugin/marketplace.json` or a path to a `.json` file. Any other kind of file is rejected with `File path must point to a .json file (marketplace.json)`.

**2. Run the add command**, inside a session or from your shell:

```text
/plugin marketplace add ./my-marketplace
```

```shell
claude plugin marketplace add ./my-marketplace
```

**3. Handle `Path does not exist: <path>` if it appears.** Nothing was found at the location you gave. A relative path such as `./my-marketplace` resolves against your current directory, so read the resolved path printed in the message. Then run the command from the directory where the relative path begins, or pass an absolute path to the marketplace directory.

**4. Confirm the result.** After a successful add, `/plugin marketplace list` shows the marketplace.

## A similar message with a different cause

`Marketplace file not found at <path>/.claude-plugin/marketplace.json` also prints a path, but it means that Claude Code cloned or downloaded a marketplace and found no `marketplace.json` at the expected place inside it. The add command shows it as `Failed to add marketplace: Marketplace file not found at ...`. The default location is `.claude-plugin/marketplace.json` at the repository root. If the marketplace is yours, put the file there and add the marketplace again. If someone else hosts it, ask the owner for the exact source they publish.